A certificate option change on a Claude Enterprise MCP tunnel that is already running works by replacement. You make a second install, and it replaces the first. The options you can be moving between are a setup token, your own CA (certificate authority) and your own server certificate, which differ in how much certificate work is left to the tunnel stack's setup component.